Kenji organizes an internal hackathon and collects team ideas in a Claude artifact that saves entries. He plans to share it for one week so mentors can look through the ideas, then stop sharing and treat the list as closed again.

Stopping the share won't necessarily pull everything back. People in his organization who can open a shared Claude artifact can usually duplicate it too. A duplicate includes the saved entries that the person could see at the moment they made it, and they keep that copy after Kenji stops sharing.

So the decision belongs before the Share click. Kenji reviews the saved entries first and shares with only the mentors who need them. If some entries shouldn't travel in a copy, he can ask Claude in the conversation to change or clear them beforehand.